**Tracing where a Claude Code response came from**

To find the responses produced by user-defined subagents in Claude Code's OpenTelemetry data, filter `claude_code.assistant_response` events for the value `"agent:custom"`. Other subsystems report values such as `"repl_main_thread"` or `"compact"`. These labels for the subsystem issuing the request are stored in `query_source`. The identifier of the model involved, such as "claude-sonnet-5", is on the same event in the `model` attribute.